**Ready pods in a Claude Enterprise MCP tunnel rollout**

Ready, for a pod of a Claude Enterprise MCP tunnel on Kubernetes, means connected to Anthropic. A change is complete when each new pod is Ready and no old pod is left. If the new pods don't become Ready, correct whatever stalled the rollout immediately, because the remaining old pods serve only until they restart. With the default install name, this command lists the pods:

```bash
kubectl -n mcp-tunnel get pods -l app.kubernetes.io/component=gateway
```